Tier 1 status for a Model Context Protocol (MCP) SDK depends partly on how it handles deprecations. SEP-2596 (created 2026-04-17, Final) makes its SDK obligations conformance criteria for that tier: the SDK MUST mark the API of a Deprecated feature with the language's native mechanism and SHOULD emit a runtime warning when the feature is exercised. A Tier 1 SDK that persistently fails to surface a Deprecated feature is subject to the Tier Relegation Process, which SEP-1730 defines.